Halfway through listing Claude usage for several thousand API key and model combinations, the reporting script of a restaurant-ordering platform stops with HTTP 410.

A 410 from the beta Usage and Cost Analytics API on Claude Platform (`/v1/organizations/analytics/usage` and `/cost`) means the paging cursor expired because the data refreshed during the walk. The fix is to start again from the first page. The error can reach a curl script or an SDK iterator that fetches pages automatically, so both kinds of client need a restart path.

With curl, normal paging works like this:

1. Send the request and read `has_more` and `next_page` from the response.
2. While `has_more` is true, repeat the request with the same parameters plus `page=<next_page>`.
3. On a 410, go back to step 1 without `page`.